Deciding which file or directory to inspect is left to Claude. A user writes something like "Can you fix the syntax error in my code?", and a supported model such as claude-fable-5-2 works out what it has to see in order to help. For this to happen, the opening Messages API request must carry both that kind of prompt, one that might call for examining or modifying files, and the definition of the text editor tool.